Lucía, a data analyst, asks Claude to build a chart using a library that has to be downloaded. The script can't reach the internet, and she files a bug with her admin.

Her company's Enterprise defaults explain it. In the new unified Claude experience (Chat and Cowork unified), code runs in an isolated cloud sandbox managed by Anthropic. The Allow network egress setting decides which internet destinations that code can reach, and for Enterprise it is off by default.

An admin finds it in Organization settings > Capabilities > Code execution, with four choices:

- off
- package managers only
- a custom list of domains
- all domains

Package managers only suits Lucía's library download without opening other destinations. If her scripts also need particular sites, a custom list of domains fits. Admins are advised to review this setting before turning the unified experience on.